A subsidiary that makes museum audio guides stores its code on the parent company's Git server. The hostname resolves to a private address, and the parent's IT department owns the DNS records. The subsidiary's developer runs the agent server and needs sessions to reach that code.

Self-hosted Claude Managed Agents has a setting for private hostnames, `git.private_hostnames`, but it is meant for names whose DNS records you control. Here someone else controls them, so the developer refers to the host by IP address. With a made-up address, the settings file reads:

```yaml
git:
  allowed_hostnames:
    - 10.20.0.15
```

The same address replaces the hostname in repository URLs, including the HTTPS URL given when a repository is attached to a session. If the host uses a private certificate authority, the developer also trusts that authority, then applies the change.